Family trees take many lookups, so a genealogy agent on `claude-opus-5-6` is set up to condense its history and drop old record results as a job goes on. In one run, that housekeeping seemed to pause for the remainder of a request and then came back on the following one.

The agent's archive tools use strict tool use on the Claude API (`strict: true`, which makes inputs follow the tool's JSON Schema). The housekeeping comes from two features: compaction at a token threshold and tool result clearing. When a strict call fails to match its schema, or names a client tool that the request does not include, both features might not run again until the next request.

The developer should not count on either one running later in the affected request. If that response stops with `schema_enforcement_failed`, a rare case, it should be discarded with its calls left unrun.